**Giving a slow gateway more time to answer `/v1/models`**

Three seconds, or `3000` milliseconds, is how long Claude Code waits by default for a gateway to answer `/v1/models` at startup once `CLAUDE_CODE_ENABLE_GATEWAY_MODEL_DISCOVERY` has turned on gateway model discovery. A slower gateway needs a larger number in `CLAUDE_CODE_GATEWAY_MODEL_DISCOVERY_TIMEOUT_MS`, an environment variable supported from v2.1.269 onward. Write the milliseconds as bare digits. A value such as `8s`, a negative number or `0` leaves the three-second default in place.

```json
{
  "env": {
    "CLAUDE_CODE_GATEWAY_MODEL_DISCOVERY_TIMEOUT_MS": "8000"
  }
}
```